**I'm new to all this and my agency just heard that Claude Code and Cowork showed up in the government desktop app. What would we actually do with them?**

Anthropic named two kinds of work when it announced the public beta on July 7, 2026. According to the company, a public sector team using Claude Code and Claude Cowork in Claude for Government Desktop can modernize the software behind a public service, or it can work directly with files on the desktop. Anthropic tied those uses to the way the product is made and delivered: it is built on the application that commercial customers use and comes through a FedRAMP High authorized environment. Both products were in public beta at the time of that announcement.